**Why `parse()` needs `await` in async Claude API code**

An upgrade to v1.0 of the Anthropic Python SDK could call for adding one keyword to asynchronous code. As of the August 20, 2026 release, turning a raw result into its parsed form on the async client was written like this:

```python
await response.parse()
```

The results affected were those returned through `.with_raw_response`. A search for that name in async modules shows which `parse()` calls need the `await`.